Diego has just split his research lab's Claude Code plugin commands into three sibling folders: one for core commands, one for administration and one for workflow automation. His next question is how to tell Claude Code where the extra folders are.

The answer is in the plugin manifest, the `.claude-plugin/plugin.json` file. Anthropic's plugin-dev plugin shows the configuration in the component-patterns reference of its plugin-structure skill, which calls this layout a categorized command structure. Each directory is listed as an entry in the manifest's `commands` array:

```json
{
  "commands": [
    "./commands",
    "./admin-commands",
    "./workflow-commands"
  ]
}
```

The example includes `./commands` in the array alongside the two additional directories. According to the same reference, Claude Code reads the manifest at startup and looks for components in default and custom paths. Diego writes one entry for each of his three folders, following the example's form.